Text left in a form, along with anything else showing on the page, may become visible to Claude at the moment a user returns control of the browser to the agent. During the time the user is in control, the page is not seen by Claude. Anthropic gives this caution for the feature that lets a user take over the browser in Claude Duet, its agent that acts on a user's behalf.